**A chart tool that returns pictures**

Amara's analytics assistant has a tool that draws sales charts. She describes each chart back to Claude in words because her version 0.20.0 of the Anthropic TypeScript SDK predates image results. She also pads the prompt with instructions about tool selection, and her interface does not stream tool calls.

Version 0.21.0, released 2024-05-16, addressed all three points. It added:

- the `tool_choice` parameter for requests that use tools
- image block params inside `tool_result.content`, the content that an application returns after running a tool
- streaming for `tool_use` blocks, the blocks in which Claude requests a tool call

After upgrading to 0.21.0 or later, Amara can place the chart as an image block in `tool_result.content`. Tool use was still in beta at 0.21.0; it became generally available in version 0.22.0 (2024-05-30).